**Skip for now** appears on two screens while creating a Linked billing (beta) OAuth app in the Claude Console: the one that asks for client authentication and the **API authentication** screen. Clicking it on both lets the Console create the app without those settings, which are filled in afterward. In the meantime, the app's page displays a warning about what to set up next.